**Our eval results come from a homegrown harness and look nothing like `.claude/hillclimb/<flow>/`. Do I have to reorganize everything on disk to get the hillclimb report?**

No reorganizing is needed; write a custom adapter. When data is not laid out like `.claude/hillclimb/<flow>/`, the adapter is simply a function that reads whatever you have and returns a dict matching the hillclimb state schema (v2), including the required `metrics`, `variants` (baseline first) and `examples`. Then pass that state directly to the renderer, which produces `report.html`:

```
render.render(state)
```

Here `state` is the value your function returned. The report builder script, `build-report.mjs`, contains the one-liner for this call if you want a working reference.